**I'm auditing an inherited Bedrock codebase. Which Claude model IDs should I grep for because they're deprecated?**

Anthropic's model table for Amazon Bedrock's `bedrock-runtime` endpoint marks three models as deprecated. Search for these base IDs, which normally follow a routing prefix and a period:

- Claude Opus 4.5, `anthropic.claude-opus-4-5-20251101-v1:0`, takes `global`, `us` and `eu`.
- Claude Opus 4.1, `anthropic.claude-opus-4-1-20250805-v1:0`, takes `us` alone.
- Claude Sonnet 4.5, `anthropic.claude-sonnet-4-5-20250929-v1:0`, takes `global`, `us`, `eu`, `jp` and `au`.

A date in the ID isn't the signal, since Claude Haiku 4.5 (`anthropic.claude-haiku-4-5-20251001-v1:0`) has one and isn't marked deprecated. Amazon Bedrock's model lifecycle page gives the current retirement dates.